A bicycle courier service stores Claude organization events in a table partitioned by month. Its developer created partitions starting from the month the Compliance API was turned on, reasoning that nothing older could exist. During the initial load, a handful of rows fail to insert because their dates fall before the first partition.

Those rows can be legitimate. The Compliance API Activity Feed normally begins at first enablement, with no backfill of earlier activity. Access Transparency events are the exception: when an organization is enrolled in Access Transparency, as this one is, they are recorded even while the Compliance API is off. The feed can therefore hold some that predate enablement.

The table needs a partition that accepts earlier dates, and any initial `created_at.gte` bound should reach back before enablement if those events are wanted. Other activity from that period will remain absent.